The app's default workspace in Claude Platform OAuth (beta) hosts every request made with a Linked billing customer's access token. That makes archiving it a consequential step, because archiving the workspace revokes every token in it. Check whether a workspace is set as your app's default before you archive it.